**Q: If I hand over a science lesson without naming tiers, `k12-lesson-differentiation` should check with me just once before generating, correct?**

Correct, as far as tier scope goes. Rule R8 (scope and defaults) in the science reference of Anthropic's `k12-lesson-differentiation` skill instructs Claude to ask one combined question before generating when tier scope isn't specified:

> "I'll differentiate this into below / at / above grade-level tiers — are those the right three? And any specific learner needs I should know about (ELL levels, IEP goal areas)? If not, I'll apply UDL defaults (sentence supports and vocabulary support across all tiers)."

ELL refers to English language learners, IEP to individualized education programs, and UDL to Universal Design for Learning. When you have already specified scope, the skill has Claude apply its defaults silently and proceed.